**Tool runner compaction versus a manual chat loop**

Tool runner compaction in the Anthropic Python SDK (0.74.1 or later) is automatic and serves agentic workflows with tools. It triggers when the token threshold is reached, the SDK makes the summary request to Claude, and the SDK replaces the messages. It is switched on with the `compaction_control` parameter of `tool_runner`. A manual chat loop for user-driven conversations leaves all three jobs to the developer, according to the Claude Cookbook (November 2025).

```python
compaction_control={
    "enabled": True,
    "context_token_threshold": 5000,
}
```